# Worked example: reading a Compliance API 403 scope error

An integration has been exporting chats through the Claude Compliance API with a Compliance Access Key (`sk-ant-api01-...`). The team adds a step that lists groups, and the new call fails with status 403:

```json
{
  "error": {
    "type": "permission_error",
    "message": "Missing required scopes. Got: ['read:compliance_user_data'] Needed one of: ['read:compliance_org_data', 'read:org_audit']"
  }
}
```

**What the status says.** The key in `x-api-key` is valid. It lacks a scope, meaning a named permission, that this endpoint accepts.

**What the message says.** After `Got:` come the key's own scopes, here only `read:compliance_user_data`. After `Needed one of:` come the alternatives that a read endpoint accepts, and holding one is sufficient. A delete endpoint would print `Needed:` with the scope it requires. Nobody has to open claude.ai or the Claude Console to find these values.

**Why two scopes are listed.** `read:compliance_org_data` is the scope for the organizations, roles, groups, effective-settings and Security posture endpoints. `read:org_audit` is a read-only audit scope that covers all Compliance API read endpoints, so read endpoints list it as an alternative.

**Two fixes that fail.** One engineer proposes adding the scope to the existing key, but a Compliance Access Key's scopes are fixed at creation. Another suggests a Console Admin API key (`sk-ant-admin01-...`). A key made on the Admin keys page in the Claude Console cannot hold `read:compliance_org_data`, so it cannot read organization metadata.

**The fix that works.** The team creates a new Compliance Access Key with `read:compliance_org_data` selected, along with `read:compliance_user_data` for the chat export, and resends the request with it.